`requires_action` is a `stop_reason.type` value on the `session.status_idle` event in Claude Managed Agents. It means that the agent is waiting on an event that the client has to send, such as a tool confirmation (`user.tool_confirmation`) or a custom tool result (`user.custom_tool_result`). The client handles the pending request and keeps reading the stream. Inside a TypeScript SDK stream loop, the check looks like this:

```ts
if (event.type === 'session.status_idle') {
  if (event.stop_reason.type === 'requires_action') continue // waiting on you
  break
}
```